If a plugin that your Claude Code plugin relies on has published `2.0.0-beta.1`, an ordinary semantic-version range on that dependency, such as `^2.0`, will not match it. Pre-release versions are left out unless the author of the depending plugin asks for them. The way to ask is to write the range with a pre-release suffix, for example `^2.0.0-0`:

```json
"dependencies": [{ "name": "secrets-vault", "version": "^2.0.0-0" }]
```